# Troubleshooting: `structuredContent` property access stops compiling in TypeScript

**Symptom.** TypeScript code that calls a Model Context Protocol (MCP) tool used to type-check, and it fails once the SDK's types follow SEP-2106. The failing lines read a property from `structuredContent`, the field of a tool result that holds its JSON value:

```typescript
const result = await client.callTool({ name: "get_weather", arguments: { ... } });
const temp = result.structuredContent?.temperature;
const city = result.structuredContent?.["city"] as string;
```

**Cause.** SEP-2106, a Final proposal created on 2026-01-06, widens the field's type from `{ [key: string]: unknown }` to `unknown`. TypeScript does not permit property access on an `unknown` value until a guard has narrowed it. The wire format is the same as before, so the break is confined to source code in typed consumers. It is also deliberate: the old type was false whenever a tool returned something other than an object.

**Fix.** Confirm that the value exists, is an object and is not an array, then cast and read the field:

```typescript
const sc = result.structuredContent;
if (sc && typeof sc === "object" && !Array.isArray(sc)) {
  const temp = (sc as Record<string, unknown>).temperature;
}
```

**What to look for in the SDK.** Under the proposal, SDKs update their generated types to `unknown` for `structuredContent` and to open-ended shapes for `inputSchema` and `outputSchema`. Maintainers SHOULD describe the migration in their release notes, so those notes are the first place to check. Where it is ergonomic, they SHOULD also supply typed helpers, for example generics over a tool's `outputSchema`, which spare consumers from writing the guard by hand.

SEP-2106 records the design as accepted; the current MCP specification is authoritative for present requirements.